Deciding where Claude responds in Slack is limited to two roles: Owners of the Claude organization and Claude Tag admins. Nobody else can flip an **Enable Claude Tag** switch or the **Respond in all channels** switch. Since those switches determine where Claude is turned on, a healthcare organization should consider whether it trusts a person to approve channels as free of protected health information before granting them the **Claude Tag Admin** permission.